About 50px of padding on each side, added to the field area, gives the `<width>` and `<height>` of a crop around a form field on a PDF page image. The crop's top-left corner, `<x>, <y>`, is the rough position estimate with padding subtracted. Fields that sit close together share one crop where that is possible. These values fill in `magick <page_image> -crop <width>x<height>+<x>+<y> +repage <crop_output.png>`, the ImageMagick command used for zoom refinement in FORMS.md of the pdf skill in Anthropic's anthropics/skills repository.